The Code with Claude workshop "How we Claude Code" gives participants two things to do. First, they configure a real repository the way Anthropic does internally, using four kinds of setup: project context files, custom commands, hooks and subagents. Second, they run the same task twice, once with stock Claude Code and once with the tuned version, meaning the one with that configuration in place. The comparison lets participants see the difference for themselves.